**New to this. While adding a custom connector in Claude, I got a setting called "OAuth client" with something already selected. What does it control, and should I change it?**

The **OAuth client** setting chooses how Claude identifies itself to the authorization server of the Model Context Protocol (MCP) server you're connecting. The choices are Claude's own published client (CIMD), automatic registration (DCR), or a client that you registered yourself.

You see this setting in the **Add custom connector** dialog unless you choose **API key** or **No sign-in** as the way people connect. As for changing it, keep the option that Claude selected unless the server's documentation says otherwise.